**Checking champion kit material before sharing it inside a company**

Frequent updates to Claude Code mean that a detail tied to a particular version may no longer match what colleagues see. An engineer who plans to circulate material from the Claude Code champion kit, Anthropic's guide for people encouraging team adoption, should therefore confirm those version-specific details first, ahead of any internal distribution. The reference to check them against is the official Claude Code documentation at code.claude.com/docs.